A release engineer at a software team worries that if an automated agent rewrites its own instructions, the changes will be hard to inspect and nobody will know why they happened.

Warp's self-improving agent design, built on the Claude Platform, answers this by keeping the instructions in skills, which are file-based encodings of knowledge kept out of the raw prompt. An outer improver agent proposes edits to the base skill, and since the whole update is a skill file, it travels through the ordinary code-review workflow like any other change. In Warp's issue triage example, the improver's PR came with a description that explained which feedback signals had prompted the change and what the change altered. The engineer can therefore read the diff and its reasoning in the same place he reviews the rest of the codebase.